**Who writes a Claude context folder, and when it is read**

A context folder is a set of files that Claude can reference, and it has two authors: the user writes files in it, and so does Claude. Reading happens on demand, meaning that Claude opens a file when the task at hand needs it. A Claude project is the exception to this pattern. When the folder is a Claude project, Claude can read all of the files in every chat.